**Starting outside auto mode in interactive sessions**

A developer working in unfamiliar code may want Claude Code to ask before acting instead of letting auto mode's classifier model approve actions. When the session runs on Amazon Bedrock, Google Cloud's Agent Platform, Microsoft Foundry, or a signed-in Claude apps gateway, two controls change how interactive terminal and VS Code sessions begin. In the VS Code extension, a different permission mode can be chosen from the mode indicator. In settings, the key to set is `permissions.defaultMode`, given a value such as `plan` or `default` (Manual mode).